**Inspector `--load-subscribe` run: when is a late notification "missed", and what's in the output?**

Once the MCP Inspector's fan-out run finishes, subscribers get a grace period to receive outstanding `notifications/resources/updated` messages. `--load-subscribe-wait` sets its length in seconds, and it defaults to `2`. Anything still undelivered when that window closes is recorded as missed, so raise the value if you want to give slow deliveries longer.

The results land in the summary's `fanout` block, which contains:

* `updates`, the number of updates expected per subscriber
* `delivered`, `missed`, `sessionsMissed` and `unexpected`
* `deliveryMs`, the delivery latency
* `connectMs` and `subscribeMs`, the setup costs